`~~category` placeholders are a naming convention that many plugins in Anthropic's knowledge-work-plugins repository use in their files. A placeholder such as `~~CRM` or `~~email` stands for a kind of tool rather than a product. The sales plugin's skills take a different approach and name the category in plain words: "the CRM", "email", "the calendar", "call transcripts". The result is the same in both styles, because the skill refers to a category and any connector in that category works.